**If Claude Opus 5 prints a tool call inside its reply text, does the platform pick it up and run it anyway?**

It doesn't. With thinking turned off, Claude Opus 5 can write a tool call into its text output, and a call written there never runs. Suppose your travel agent app shows a flight search call in the middle of a sentence: no search took place.

There is a second effect to watch for. The text containing that call stays in the conversation history, so it is still present on later turns. The recommended fix on the Claude API is to use adaptive thinking at a lower effort level, which means leaving out `thinking` or sending `{"type": "adaptive"}` and reducing `output_config.effort`.